**Briefing: using `/demand-draft` as a non-lawyer**

Anthropic's litigation-legal plugin, part of the claude-for-legal repository, includes the `/demand-draft` skill for drafting demand letters. Before a letter is sent, the skill tells Claude to read `## Who's using this` in the plugin's `CLAUDE.md` config file. If the role there is Non-lawyer, an extra check applies.

**The warning.** The user is told that sending has legal consequences: the letter creates a record, can trigger statutes and counterclaims, and may waive privileges or constitute admissions. This comes on top of the reviewer note attached to every draft, which cautions that sending may amount to an attorney communication, raise FRE 408 (or state-equivalent) implications, and start the clock on disputes, counterclaims and statutes.

**The question.** "Have you reviewed this with an attorney?" Without an explicit yes, the letter is not marked as sent and the send mechanics are not run.

**If the answer is no.** The skill generates a one-page summary to bring to an attorney. It covers the counterparty and dispute, the demand and deadline, tone posture, FRE 408 or settlement-communication status, privilege and admission risks flagged in the pre-draft gate, what could go wrong, and what to ask.

**Finding counsel.** The skill calls the professional regulator's referral service the fastest starting point: the state bar in the US, SRA/Bar Standards Board in England & Wales, the Law Society in Scotland, Northern Ireland, Ireland, Canada and Australia, or the local equivalent.

**After a yes.** Delivery (certified, email or both), proof of delivery and distribution copies come next. The compliance deadline, an escalation plan for silence, and a follow-up check-in, typically 2 business days past the deadline, are then scheduled.